**Listing and changing caps through the gateway admin API**

*How do I see only the group caps on our Claude apps gateway, and how do I change one?*

Both use `/v1/organizations/spend_limits`. A `GET` lists configured caps and accepts `limit`, `after_id`, `before_id`, and `scope_type`, which is `organization`, `rbac_group`, or `user`:

```bash
curl -sS "https://claude-gateway.internal.example.com/v1/organizations/spend_limits?scope_type=rbac_group" \
  -H "x-api-key: $GATEWAY_ADMIN_WRITE_KEY"
```

A `POST` creates or updates the cap for a `{scope, period}` pair. This sets $100 per day for each member of `contractors`, with the amount in USD cents:

```bash
curl -sS https://claude-gateway.internal.example.com/v1/organizations/spend_limits \
  -H "x-api-key: $GATEWAY_ADMIN_WRITE_KEY" \
  -H "Content-Type: application/json" \
  -d '{"scope": {"type": "rbac_group", "rbac_group_id": "contractors"}, "amount": "10000", "period": "daily"}'
```

Keys in `admin.read_keys` can only `GET`, so the `POST` needs full access, such as a key from `admin.write_keys`.